**Q: I was on a Max plan when Claude Cowork and chat merged. Was there a toggle I needed to flip to get the combined version?**

No. When Anthropic announced the merger of Claude Cowork (its separate space for bigger work) and chat on September 16, 2026, it said there was nothing to turn on. Max was among the first plans to get it, along with Pro and Ultra. The rollout covered both existing and new users on those three plans, in the Claude app on web, desktop, and mobile. Anthropic described it as arriving over the coming weeks, so the merged experience was not promised to every account on the announcement day itself.